**Q: I've worked on plenty of SDKs, and every team has its own taste about helpers and caching. What does anthropic-sdk-typescript expect?**

Its `CLAUDE.md` contributor guide starts by telling you to ask how the repository already does the thing. A new sibling follows the shape of the existing ones, and a shared helper gets extended rather than copied into a feature's folder.

Two rules cover when a helper should exist. One with a single caller is inlined. When you extract a helper, every existing caller moves to it in the same PR.

Caching has its own bar: add a cache only for a cost you have measured, and give that number in the PR.